**A conversation before deleting: what to save from a Claude Tag channel**

Two engineers at a Claude Enterprise organization were about to remove #catalog-migration through the beta Claude Tag API.

"Should I warn the team that the channel is disappearing?" Ines asked.

"Nothing happens to it in Slack," Tomas said. "It isn't deleted, archived, or changed, and its messages stay. What goes is Claude Tag's data: settings, sessions, memory."

"We attached a Bundle that other channels use."

"The attachment is deleted, but the Bundle and its contents aren't. Sessions and their transcripts are deleted, even ones still running. So are the routines, which are the scheduled tasks, and the artifacts published from the channel. Memory goes too, meaning what Claude keeps about the channel between sessions."

Ines said she had already saved the settings that the API returned.

"That copy is incomplete. The channel's own lists of plugins, skills, and channel managers don't show in the API, and removal deletes them. Open the channel in claude.ai first, because there's no undo."

"And the transcript where we settled the schema?"

"Export it before sending the request. Transcripts name the channel by its agent ID, so look for that."

"After that, is every trace gone?"

"Don't count on it. Some sessions that were restarted or expired can remain with their transcripts. So can workspace notes Claude saved from the channel, and files on our self-hosted runners. An artifact can survive if a person owns it now or if it was published before the channel got its current ID. And for a channel shared across an Enterprise Grid, the memory and other data can remain as well."